Agents are a beta resource in the Claude API, yet listing them with the `ant` command-line tool takes no manual beta header. The CLI fills it in because the command sits in the `beta:` namespace, and `--beta <header>` is needed only to override that default. Printing the HTTP request confirms the automatic behavior:

```bash
ant --debug beta:agents list
```

Among the request headers in the output is `Anthropic-Beta`, carrying the value `managed-agents-2026-04-01`.